**Locating the invalid entry in a managed policy**

To fix a Claude Code managed policy that lost some of its entries, you need to know which source and which field were at fault. A developer working interactively sees the invalid entries in a startup dialog, and anyone running Claude Code non-interactively with `-p` gets a summary on stderr. For the listing that pairs every invalid entry with its source and field, run `claude doctor`.